**Separating a rival drug's stage by indication and region in asset-comps**

A competing drug can be further along in some other indication or region than it is in the indication being analyzed. The asset-comps skill from the anthropics/life-sciences repository keeps those higher stages apart in a field of their own:

```json
"other_stages": "[higher stages in other indications or regions, e.g. Marketed in [indication] (EU), or none]"
```

The status in the subject asset's own indication (Preclinical, Phase I, Phase II, Phase III, Under review, Marketed, Withdrawn or Discontinued) goes in `stage`, with its regions in `stage_region` and its link in `stage_source_url`. All four fields belong to competitor entries in `enumeration.json`.